Amara leads a small operations team and wants to follow an agent's review run while it happens. So far, the developer beside her has been pasting terminal output into their group chat.

A Claude Managed Agents session can be watched in the Console, and its address is built from the session id: `https://platform.claude.com/workspaces/default/sessions/{session.id}`. The Claude Cookbook's MongoDB Atlas fraud-review example prints that link in Python right after `client.beta.sessions.create` returns the `session` object:

```python
print("session:", session.id)
print(f"Watch in Console: https://platform.claude.com/workspaces/default/sessions/{session.id}")
```

The id in the cookbook's run begins with `sesn_`, and the output looks like this:

```
session: sesn_01LbAUC1V36CQS3Sk26eixTc
Watch in Console: https://platform.claude.com/workspaces/default/sessions/sesn_01LbAUC1V36CQS3Sk26eixTc
```

With those two lines in the script, the developer gets a Console link for each session the script creates.